# Troubleshooting: Recorded Findings Are Gone in the Next Session

**Symptom.** You run the Python research agent from the Claude Cookbook context engineering example (March 20, 2026). It calls `record_finding` successfully, but a second session has none of those findings.

**Cause 1: `record_finding` is session-local.** This custom tool adds each finding to a list held for the current session, and its description states that findings are not persisted across sessions. The behavior is intended, since cross-session persistence is the role of the Claude API memory tool.

**Cause 2: the run never had the memory tool.** The agent loop, `run_research_session`, adds the memory tool only when you pass a `memory_handler`, the client-side object that handles memory calls:

```python
tools = list(BASE_TOOLS)
if memory_handler is not None:
    tools.append(MEMORY_TOOL_SPEC)
```

Baseline runs, clearing runs and compaction runs go without it.

**What will not help.** Enabling compaction or tool-result clearing does not solve this problem. As a rough model, compaction compresses the whole context window once it gets too large, and clearing removes stale, re-fetchable data within the window. Memory is the one that moves information outside the window so that a later session can read it.

**Fix.** Pass a `memory_handler` to `run_research_session`. In an agent of your own, add the memory tool to the `tools` list. The declaration needs no beta header and has just two keys. It has no `description` and no `input_schema`:

```python
{"type": "memory_20250818", "name": "memory"}
```

Declaring the tool does not create storage. You implement the backend and its commands (view, create, str_replace, insert, delete, rename), which also means you control what is stored and for how long.